**Q: I found a file called interview-guide-structure.md in Anthropic's small-business plugin. What is it for?**

That file is a reference inside the job-post-builder skill of the small-business plugin, which lives in the GitHub repository anthropics/knowledge-work-plugins. It covers how to build two things: an interview guide and the scoring rubric that goes with it.

The reference names three benefits of a good guide. It reduces bias, it improves consistency, and it makes debrief conversations (the discussions interviewers hold after meeting a candidate) sharper. Its explanation for the sharper debrief is that everyone evaluated the same things the same way. The plugin's README adds a caution that applies here: the plugin assists with small business workflows but does not provide HR advice, so you should review its outputs before use.